Halfway through configuring his agency's new Claude for Government deployment, Omar was pulled into other work. Returning days later, he can't remember what he finished and starts writing his own checklist of remaining steps.

The tenant admin portal has a guided path for this. Its setup wizard walks a tenant administrator through setting up a new tenant, the agency's overall deployment, step by step. Omar reaches the wizard through the **Resume setup** banner, which appears above the navigation and stays there until the tenant is fully set up. As long as his setup is incomplete, he can open the portal, find that banner, and use it to return to the wizard. Only tenant administrators can open the portal, so the wizard is reached by people on that list.